**If I switch skill scanning off, everything that was blocked becomes available again, correct?**

Not automatically. In Claude Desktop on third-party (3P), turning off skill scanning, the check for malicious skills and uploaded plugins, doesn't unblock a skill or plugin. Users do have a way around the block, though. While scanning is off, someone who uploads a **Blocked** (failed the scan) or **Not reviewed** (no scan result) skill or plugin again can use it, because the app no longer scans it. Editing such a skill has the same effect. Disabling the feature therefore lets previously rejected content back in whenever a user re-uploads it or edits the skill.